**Q: I'm new to this and I've never scanned my signature. What will Claude want from me when I start signing a PDF with the PDF Viewer plugin?**

The first step of the `/pdf-viewer:sign` command, part of the PDF Viewer plugin in Anthropic's anthropics/knowledge-work-plugins repository, is getting the signature image. The command tells Claude to ask you for a local file path to a PNG or JPG image of your signature or your initials. Since you don't have one yet, the instructions say Claude should suggest that you create one and save it to a known path. Keep in mind that the command places this picture on the page and does not produce a certified or cryptographic digital signature.